A developer at an insurance brokerage built a small service that hands each Claude for M365 user their settings, and she likes the idea of stripping the manifest to almost nothing. She moves `entra_scope` and `gateway_auth_source` into the service's response, and the add-in does not apply them.

Her service is a bootstrap endpoint, and some keys are beyond its reach. Whether the add-in signs in through Anthropic's Microsoft Entra application or the company's own, neither an ID token claim nor a bootstrap response can set these five keys:

```text
entra_sso
graph_client_id
graph_cloud
entra_scope
gateway_auth_source
```

She puts them back in the manifest, raises its `<Version>` number, and redeploys. For organizations that use Anthropic's application, `bootstrap_url`, the key that points the add-in at the endpoint, stays in the manifest as well.